**Q: I'm new to this API. My call to list connector requests returns only 20 items, and I know we have more. How do I get the rest?**

Twenty is the default page size for `GET /v1/organizations/connector_requests`. Set `limit` to any value from 1 to 100 to change it.

The response holds a `data` array of Connector Requests and `next_page`, which is a string or null. To fetch the following page, send that string back as the `page` parameter. It is an opaque cursor, so pass it unchanged:

```bash
curl -G https://api.anthropic.com/v1/organizations/connector_requests \
    -d 'limit=100' \
    --data-urlencode "page=$NEXT_PAGE" \
    -H 'anthropic-version: 2026-10-21' \
    -H 'anthropic-beta: ce-connectors-2026-09-16' \
    -H "Authorization: Bearer $ANTHROPIC_API_KEY"
```

The Connectors API is in beta and available to Claude Enterprise organizations only.